**Q: Smallest possible Python request that gives Claude the full set of desktop actions?**

Declare the computer use toolset once. The entry `{"type": "computer_toolset_20260801"}` in the `tools` array of a Messages API request makes all 17 member tools available, including `screenshot`, `left_click`, `type` and `zoom`. A member tool is one individual action inside the toolset, and you don't list members separately. No beta header is needed.

```python
client = anthropic.Anthropic()

response = client.messages.create(
    model="claude-opus-5-6",
    max_tokens=1024,
    tools=[{"type": "computer_toolset_20260801"}],
    messages=[{"role": "user", "content": "Open the calculator app."}],
)
```

Check the model first: Claude Opus 4.7, Claude Opus 4.6, Claude Sonnet 4.6 and Claude Opus 4.5 can't use this toolset and need `computer_20251124` with a beta header.